For a florist's ordering site, a developer writes a first script that tries to open a job and describe the model, prompt and tools all in that one step, with nothing created beforehand.

Claude Managed Agents expects a different order. Sessions reference a pre-created agent by ID, so every flow begins with this request:

```
POST /v1/agents
```

The fields `model`, `system` and `tools` are set on that agent object. Once the agent exists, the developer starts sessions at `/v1/sessions` that point to its ID. Suppose one holiday job needs a seasonal prompt. A session can override `model`, `system` or `tools`, and the override holds for that session only, so other sessions still get the agent's own settings. An override does not remove the prerequisite: the agent must be created first.